A developer at a Claude Enterprise customer is designing a database table for the connectors that colleagues can no longer ask for in claude.ai, and he cannot find a record ID to use as the primary key. There is none to find. In the Claude API's beta Connectors API, this restriction is a Connector Request Block, which stops the organization's members from asking for one directory connector in claude.ai. A block has no ID of its own and is identified by `directory_connector.id`, the ID of the blocked directory listing. He should call `GET /v1/organizations/connector_request_blocks` with the header `anthropic-beta: ce-connectors-2026-09-16` and key each row on `directory_connector.id`. The Connectors API is limited to Claude Enterprise organizations and is unavailable to those with HIPAA readiness enabled.